At the end of every sprint, a scrum master named Leila is asked to show stakeholders how testing went. They do not read tables of raw results, and once a month a director wants the same picture over a longer stretch. The team's results live in a Qase project.

The `reporting-quality-pulse` component of the Quality Supervisor plugin, listed in the Claude marketplace, builds a visual "Quality Pulse" report card for a Qase project. The report card is a styled HTML card. According to the listing, it covers any period the user chooses: daily, weekly, biweekly, monthly, sprint, or a custom date range. Leila asks Claude for a Quality Pulse over the sprint before her review meeting, and asks again with the monthly period for the director. If someone wants only the ten days before a launch, a custom date range handles that.